The iOS Meeting SDK environment-variables reference in the partner-built Zoom plugin (GitHub repository anthropics/knowledge-work-plugins) closes with two notes on handling sensitive values. The first is a direct instruction: "Keep secrets server-side only." The second is phrased as a suggestion: "Consider storing only short-lived meeting tokens in app memory." Among the variables that the reference lists, `ZOOM_SDK_SECRET` is described as the server-side signing secret.